On Monday morning, Tomás finds that the Claude Code work he left on his company's Linux server over the weekend has stopped. He works through an SSH remote session in Claude Desktop and wonders whether the administrator's cutoff for disconnected sessions was the cause.

That cutoff is the unattended time limit, set in `/etc/claude-desktop-ssh/settings.json` on Linux hosts and supported by Claude Desktop 6.6395.0 or later. At the limit, the remote server stops and ends its engines. Its log records this with the following line:

```
nobody has used this helper
```

The line means the limit ended that remote server. The logs are under `~/.claude/remote/run/*/` in the SSH user's home folder on the host. Before a reconnection, the line is in `remote-server.log`. Tomás has already reconnected from Claude Desktop, so he should look for it in `remote-server.log.old`.